**Q: We archived a project tag value last quarter. I assume that POSTing it again through the Admin API reactivates it?**

No. When the Add Project Tag Value endpoint of the Claude Admin API receives a value that is already on the tag key's list, it returns the existing value unchanged, and an archived value stays archived. The comparison is exact and case-sensitive.

A successful response therefore doesn't prove that the value is active. Read `archived_at` in the response: `null` means the value is active, and an RFC 3339 datetime tells you when it was archived. This endpoint belongs to the project tags beta for eligible Claude Enterprise organizations and needs the header `anthropic-beta: ce-project-tags-2026-10-09`.